**A watering plan with alternatives and repeated pieces**

A smart-garden controller turns a gardener's notes into a schedule. An amount may be a number of litres or the word "skip", and the front and back beds share one layout. The developer has been flattening everything to strings, unsure what Claude's schemas can express.

Structured outputs, which hold Claude's response or tool inputs to a JSON schema, support the types object, array, string, integer, number, boolean and null. They also support `enum`, `const`, `anyOf`, `allOf` and `$ref`/`$defs`.

```json
{
  "type": "object",
  "properties": {
    "front": {"$ref": "#/$defs/bed"},
    "back": {"$ref": "#/$defs/bed"}
  },
  "additionalProperties": false,
  "$defs": {
    "bed": {
      "type": "object",
      "properties": {
        "litres": {"anyOf": [{"type": "number"}, {"const": "skip"}]}
      },
      "additionalProperties": false
    }
  }
}
```

References can share a definition, but recursive schemas are not supported.